# Decision guide: which latency technique fits a Claude API application?

**Does the prompt already work well?** If it does not, postpone latency work. Anthropic recommends first building a prompt that performs well free of model or prompt constraints, because optimizing for speed prematurely can hide the best quality the task allows.

**Is response speed critical to the product?** Review the model choice, which is one of the most direct levers on latency. Anthropic offers models with differing capabilities and performance characteristics, and the right one best fits the application's needs for both speed and output quality. For speed-critical work, Claude Haiku 5.5 (`claude-haiku-5-5`) responds fastest while keeping high intelligence.

**Is the application already on Claude Haiku 5.5?** Adjust effort, that model's main speed and cost control. In the Python SDK, passing `output_config={"effort": "low"}` to `client.messages.create` selects the fastest and least expensive level.

**Do people read the output as it is produced?** Use streaming, the feature in which Claude begins returning its response before the output is finished. Users see text in real time, which can make the application seem considerably more responsive, and the code can refresh the interface or do other work while output arrives.

**Is the answer a single choice or a short phrase at the start of the response?** A `max_tokens` limit is usually most appropriate in this case. The parameter caps generated length, and the API truncates any response that hits the cap, possibly in the middle of a sentence or word. Truncated output might need post-processing.